`BetaTokenTaskBudget` is the type for task budgets in the Claude C# SDK. An instance is assigned to the `TaskBudget` property of a `BetaOutputConfig`:

```csharp
new BetaOutputConfig { TaskBudget = new BetaTokenTaskBudget { ... } }
```

The `...` stands for the budget's own fields. Task budgets are a beta feature, so the request is made through `client.Beta.Messages.*` with the beta `MessageCreateParams` from `Anthropic.Models.Beta.Messages`.